**Decision guide: Claude Fable 5.2, Mythos 5.2, Opus 5.6, Sonnet 5.6 or Haiku 5.5**

Size limits will not settle this choice. Each of the five models has a 1M-token context window and a 128K-token max output on the synchronous Messages API. Price, latency, knowledge cutoff and effort default are where they part.

| Model | Input / output per million tokens | Latency | Reliable knowledge cutoff | Default effort |
| :-- | :-- | :-- | :-- | :-- |
| Claude Fable 5.2 | $8 / $40 | Moderate | Jun 2026 | `high` |
| Claude Mythos 5.2 | $8 / $40 | Moderate | Jun 2026 | `high` |
| Claude Opus 5.6 | $4 / $20 | Moderate | Oct 2026 | `medium` |
| Claude Sonnet 5.6 | $2 / $10 | Fast | Oct 2026 | `medium` |
| Claude Haiku 5.5 | From $0.10 / $0.50 | Fastest | Jun 2026 | `medium` |

**Is the organization verified?** Claude Mythos 5.2 requires verification through an Anthropic verification program. It is the same model as Claude Fable 5.2, so the two rows match.

**Does recent knowledge matter?** The reliable knowledge cutoff marks the date through which knowledge is most extensive and reliable. Claude Opus 5.6 and Claude Sonnet 5.6 reach four months further than the other three.

**Is speed or price the constraint?** Claude Haiku 5.5 is rated Fastest and has the lowest starting price. These ratings are relative to the current lineup, and real latency varies with prompt length, output length and thinking effort.

**How does thinking behave?** All five use adaptive thinking, in which the model chooses how much to think and the effort parameter steers it. It is always on for Claude Fable 5.2, Mythos 5.2, Opus 5.6 and Sonnet 5.6. Claude Haiku 5.5 is adaptive without the "always on" label. The effort defaults shown are those of the Claude API.